**Q: How does the Claude for Manufacturing report skill decide what counts as a machine on a floor plan? Ours uses codes like M-04.**

The `daily-production-report` skill treats machines as labelled shapes. Walls, dimension lines, utilities, doors, columns, aisle names and notes are ignored. A box with no label is not assumed to be a machine; Claude counts it and asks about it later in setup. Coded drawings have their own rule. Where machines carry codes such as `M-04` and the drawing includes a legend or key, the key is read before the machines. The drawing label stays verbatim as `M-04`, the key supplies the name used to propose the matching asset, and the proposal states that the name came from the key.